**Q: After a session changes models, can I hand the new model a note? And when would it actually see it? I'm on the TypeScript Agent SDK.**

Use a `PostModelSwitch` hook, which fires after the session's model changes. Put your note in the optional `additionalContext` string of the hook's `hookSpecificOutput`:

```typescript
return {
  hookSpecificOutput: {
    hookEventName: "PostModelSwitch",
    additionalContext: "The model changed partway through the refactor.",
  },
};
```

The text is delivered with the next request that the new model serves. In the TypeScript Agent SDK, `additionalContext` is the only field besides `hookEventName` in the `PostModelSwitch` output.